**Q: We run a complex multi-entity group through CT Corp. My read is that the claude-for-legal entity-compliance skill would sit on top of that service and not replace it. Fair?**

A: That matches how the skill describes itself. The entity-compliance skill in Anthropic's corporate-legal plugin says it does not replace a registered agent service for companies with complex multi-entity structures. Its stated reason is that CT Corp, National Registered Agents and similar services have dedicated compliance teams and direct state relationships.

The skill names two situations that it suits best. One is a smaller organization without agent support. The other is an organization that does have support, like yours, where the skill works as a lightweight layer on top of the agent's data.